The Batch API bills requests at 50% off. For Claude Opus 4.5, the discount covers both directions of traffic. Input has a base price of $5 per million tokens (MTok), which halves to $2.50, and output has a base price of $25 per MTok, which halves to $12.50. Claude Opus 4.5 is deprecated and retires on January 22, 2027.